**Q: PHP, Ruby, Lua: which language servers does Claude Code expect?**

Claude Code reaches each language server through a code intelligence plugin, and each plugin expects a specific binary on your machine.

For PHP, install `intelephense` with npm and use the `php-lsp` plugin. Ruby's plugin and binary are both called `ruby-lsp`, and the binary is a gem. Lua's plugin is `lua-lsp`, which needs `lua-language-server`. You can get that from Homebrew, from a Linux package manager or from its releases page.

The exact install command for each binary is in the plugin's README. Install the binary first and the plugin second, and use a terminal session, since cloud sessions don't start plugin language servers.